**Do I really have to re-embed our whole codebase to move to smaller vectors? The index behind our Claude agent was built with `voyage-code-4` at the default size.**

Re-embedding isn't needed. `voyage-code-4` generates Matryoshka embeddings, which hold coarse-to-fine representations in one vector, so stored vectors can be shortened in two steps: keep the leading dimensions, then normalize again. The Python function below cuts the default 1024 dimensions to 256 and divides each row by its Euclidean norm. It raises an error on any zero-norm row to prevent division by zero.

```python
import numpy as np


def shorten(embd):
    v = np.array(embd)[:, :256]
    row_norms = np.linalg.norm(v, axis=1, keepdims=True)
    if np.any(row_norms == 0):
        raise ValueError("Cannot normalize rows with a norm of zero.")
    return (v / row_norms).tolist()
```

For new text, passing `output_dimension=256` to Voyage AI returns shorter vectors directly.